One paycheck can cover hours that fall in two different months for job costing, as happens when a work week straddles the 31st. The pay period is not cut in two for this; it stays whole, and dividing the hours is left to the books sync. Month end is therefore where period boundaries matter most, according to the timesheet intake reference in the payroll-prep skill of Anthropic's Small Business plugin.